Within 28 days prior to enrollment is the sample screening window given to show how a protocol should state the period in which screening evaluations must be done. Alongside that window, the writer sets out the order of screening events, the eligibility decision points, how a separate screening protocol (if one exists) will identify participants, and special conditions to be met at enrollment and/or first administration of the study intervention. All of this is requested in Section 8.1, Efficacy Assessments, of `FDA-Clinical-Protocol-Template.md` in the anthropics/healthcare clinical-trial-protocol skill.